Launching a Google Search campaign, a Performance Max campaign, a TikTok video campaign, or Meta single-image or carousel ads from one's own creative library is possible in a Claude chat once an ad account is linked. The link is made a single time through OAuth authorization, using the advertiser's own Meta, Google, or TikTok account. The plugin that provides this is AdWhispr Ads.